**Q: We're thinking about an iPhone app where creators host live rooms for an audience, and we'd build it on Zoom's Video SDK. Does the Zoom plugin for Claude describe anything like that, and what features does it expect?**

It does, under the name "premium creator rooms." The iOS scenarios page in the `video-sdk` skill of the partner-built Zoom plugin, part of Anthropic's knowledge-work-plugins repository, gives this use case three room-management features: host and moderator controls, audience visibility rules, and a hand raise queue. It pairs those with an event-driven participant list and speaker highlights. Premium creator rooms are the second of five iOS scenarios the plugin lists for Zoom Video SDK apps.